**Whole-conversation compaction before a `system` or `tools` change**

Whole-conversation compaction leaves no kept turns, meaning no earlier turns follow the compaction block. That makes it the safe step before replacing `system` or `tools` on a Claude model with preserved thinking, such as `claude-sonnet-5-5`: compact everything, then make the change on the next request. The Claude API would accept the block anyway when a later request uses another `system`, other `tools`, or another model that supports on-demand compaction. The risk of skipping this step is that the change can invalidate thinking in kept turns. Compaction is in beta (`compact-2026-09-04`).